**How to Start Using Memory in Claude Managed Agents**

Built-in memory for Claude Managed Agents allows an agent to learn from every session. Anthropic released it in public beta on the Claude Platform. The steps below outline a first deployment and the management options that follow it.

1. **Pick an entry point.** A first agent with memory can be deployed through the Claude Console or through Anthropic's CLI.

2. **Plan the stores and their scopes.** Memories are kept in stores, and a store can be shared across multiple agents with different access scopes. One arrangement Anthropic gives as an example makes an org-wide store read-only and lets per-user stores accept reads and writes.

3. **Watch what the agent learns.** Memory updates show up in the Claude Console as session events. Reviewing those events lets a developer trace both what the agent learned and where it came from.

4. **Manage the memories directly.** Each memory is stored as a file. Developers can export these files and manage them independently via the API, which gives them full control over what agents retain.

The last two steps use different interfaces for different jobs. The Claude Console's session events make learning visible, while the API is the programmatic route for managing the memory files.